Any site where a user is already signed in is within Claude's reach during browser automation from the Claude Code VS Code extension. The reason is that Claude shares the login state of the user's Chrome browser. For this work Claude opens new tabs. This behavior applies to browser tasks, the requests made by typing `@browser` plus the task in the chat panel's prompt box once the Claude in Chrome prerequisites have been checked.